**Reviewing a teammate's eval prompts for our Claude coding agent. What wording problems should I flag?**

Watch for three:

1. **Under-specified.** A required output, filename or format is left unstated. If the grader expects a particular file, the prompt has to name it.
2. **Over-specified.** The prompt is a step-by-step recipe, so the model has nothing left to decide.
3. **Obscure.** The case looks hard only because it is worded confusingly. The score then measures prompt-deciphering instead of the problem's real difficulty.

The first two are opposite failures, so fixing one can produce the other. Aim for a prompt that states the problem plainly, lists every required output, filename and format, and leaves the approach to the model. The difficulty should come from the problem itself.